Priya is an analytics engineer who spends most of her week building data models with dbt and checking tables in her company's data warehouse. She uses Claude and wonders whether that specialized work could be handed to a tool made for it.

The Claude marketplace lists a plugin called Altimate Code for this purpose. Its listing is at claude.com/marketplace/plugins/altimate-code. The plugin delegates dbt and data warehouse work to altimate-code, a specialized CLI agent, meaning an agent that runs from the command line.

The two names are easy to confuse. Altimate Code is the plugin in the marketplace, and altimate-code is the agent that receives the delegated work. The listing describes that agent as having 100+ purpose-built data tools, which is why it fits Priya's dbt and warehouse tasks. The page also includes a link to view the plugin's source.